**Q: Our admin issued me a personal key scoped to the whole organization. Anything extra to do before calling Claude from Go with it?**

Yes, each request also has to say which workspace it is for. When your API key is a personal or service account key scoped to the organization, put the workspace ID in the `anthropic-workspace-id` request header. The Anthropic Go SDK offers a per-request option for setting it.

That requirement is tied to the key's type and scope: it applies to personal keys and service account keys that are scoped to the organization. API keys are also not the only way to authenticate with the Go SDK, since Workload Identity Federation is among the available authentication options.